**Q: Effort values on Opus 5? And which one do I get if I set nothing?**

Claude Opus 5 has five levels for `effort`, the API parameter that controls how much Claude thinks before it answers:

- `low`
- `medium`
- `high`
- `xhigh` (extra high)
- `max`

If you set nothing, you get `high`, which is the default. Despite its name, `high` isn't the top of the scale, because `xhigh` and `max` are also available. The parameter belongs inside `output_config` rather than beside the thinking block. In the Python SDK, you select a level by passing an argument such as `output_config={"effort": "medium"}` to `client.messages.create`.